**Session events in Claude Managed Agents: the basic model**

In the beta Claude Managed Agents API, an application interacts with a session through events. The session Events API exposes three endpoints, each scoped to a session ID:

```
GET  /v1/sessions/{session_id}/events          List Events
POST /v1/sessions/{session_id}/events          Send Events
GET  /v1/sessions/{session_id}/events/stream   Stream Events
```

Listing and sending share one path and differ only in HTTP method. Streaming uses `GET` on the same path with `/stream` appended.

Two union types describe events, and they have different scopes. `BetaManagedAgentsEventParams` covers the event parameters that can be sent to a session. It has seven members, and three of them are `BetaManagedAgentsUserMessageEventParams`, `BetaManagedAgentsUserInterruptEventParams` and `BetaManagedAgentsUserToolConfirmationEventParams`. The broader union, `BetaManagedAgentsSessionEvent`, covers all event types in a session, and its members include `BetaManagedAgentsUserMessageEvent`, `BetaManagedAgentsUserInterruptEvent` and `BetaManagedAgentsUserToolConfirmationEvent`.

The `type` of a session event is defined by `BetaManagedAgentsSessionEventType`, a set of string values. Among them are `"user.message"`, `"user.interrupt"` and `"user.tool_confirmation"`.

A much smaller set of strings describes the outcome of a permission evaluation. `BetaManagedAgentsAgentEvaluatedPermission` has exactly three listed values:

- `"allow"`
- `"ask"`
- `"deny"`

A developer who is learning the API can therefore sort its names into three groups: the endpoints that list, send and stream events, the unions that define what can be sent and what can exist in a session, and the string types that label an event or a permission outcome.